The agent behind a trivia night app saved next week's answers into notes that the hosts can browse, history included. The developer wants that text wiped from the old snapshot but still wants a record of who made the change and when.

For Claude Managed Agents (beta), the fitting operation is RedactMemoryVersion. A memory version is the snapshot recorded for each change to a memory, a text document in a memory store. Redaction targets one version by ID:

```
POST /v1/memory_stores/{memory_store_id}/memory_versions/{version_id}/redact
```

Four fields are cleared: `content`, `content_sha256`, `content_size_bytes` and `path`. The answers disappear from that version together with their hash, size and location. The actor and the timestamps are preserved, so the history still shows who acted and at what time.